**When I pull a Workspace's members through the Claude API, what does one member look like? I mostly want to know whether I can see each person's role.**

Yes, the role is there. In the sample 200 response for List Workspace Members (`GET /v1/organizations/workspaces/{workspace_id}/members`, a beta organization endpoint of the Claude API), the member inside the `data` array has four fields:

```json
{
  "type": "workspace_member",
  "user_id": "user_01WxYzAbCdEfGhJkMnPqRsTu",
  "workspace_id": "wrkspc_01AbCdEfGhJkLmNpQrStUvWx",
  "workspace_role": "workspace_admin"
}
```

`type` is `"workspace_member"`. `user_id` identifies the user and begins with `user_` in the sample, while `workspace_id` identifies the Workspace and begins with `wrkspc_`. The role appears in `workspace_role`, which is `"workspace_admin"` for this example member.